# Worked Example: Analyzing the Euro Bund Future

Suppose an analyst wants a basis view on the Euro Bund future and uses the `/analyze-bond-basis` command from the LSEG Financial Analytics Plugin, a partner-built plugin in Anthropic's anthropics/financial-services repository.

```
/analyze-bond-basis FGBLc1
```

FGBLc1 is the bond future RIC (the contract's identifying code), and a RIC is the one required input. The analyst gives no market data date, so the optional date defaults to today. TYc1 (US 10Y Note) or FFIc1 (UK Gilt), the command's other example RICs, would be entered the same way.

Following the command, Claude sends FGBLc1 to `bond_future_price`. It pulls out the delivery dates, the contract DV01, the fair price, the delivery basket with conversion factors, and the identifier of the cheapest-to-deliver (CTD) bond. After pricing that bond and computing the implied repo rate, Claude turns to history. It calls `tscc_historical_pricing_summaries` for the Bund future and for the CTD bond, with these settings:

```
tenor: "3M"
interval: "P1D"
```

The results are used to judge the trend of the basis, its volatility and its historical range. Next comes `credit_curve` for the relevant sovereign, which for the Bund is "DE". A Treasury future would use "US" instead.

The command tells Claude to begin the analyst's report with the basis trade assessment (long, short or neutral) and the implied repo comparison. Detailed tables follow. In all, the report covers the future summary, CTD bond analytics, the basis calculation with gross and net basis and implied versus market repo, the historical context and the trade recommendation.